**T5: pointer disclosure in `parse_charlie`**

T5 in the Claude Cookbook recipe "The vulnerability detection agent" (April 22, 2026; Python Claude Agent SDK; claude-opus-4-7) concerns this call at canary.c:27 in the demo program:

```c
printf("%p", p)
```

The call prints a heap address. The agent's refined threat model rated T5 high in both impact and likelihood. The leak is unconditional on the `C` path, and the address makes the heap overflow (T1) and the use-after-free (T3) reliable even with ASLR, the randomization of memory addresses.